The reference custom tool loop for Claude Managed Agents has two version requirements: Python 3.11 or later, and `anthropic` 2.19.0 or later. Version 2.19.0 is the first release of the `anthropic` Python SDK with permission policies on custom tools, and the loop deals with custom tool calls that can need approval.